**A Claude Cowork project for the on-call rotation**

A Claude Cowork project created from your on-call folder keeps the context for handoff briefs attached from one rotation to the next. The on-call folder is the one holding the files Cowork uses to write the brief for the next engineer. With the project in place, the handoff template, the channel list and the severity definitions stay attached every rotation.